**Which activity analytics method do you need? A guide for the Anthropic Python SDK (beta)**

Organization analytics in the Anthropic Python SDK lives under `client.beta.organization.analytics`. Choosing a call means choosing a resource, because every analytics resource offers a single method, `list(**params)`, which issues a GET request under /v1/organizations/analytics/. Six of the fourteen resources cover usage and cost: `usage`, `cost`, `usage_report`, `user_usage_report`, `cost_report` and `user_cost_report`. This guide covers the other eight, which report activity.

**If you want activity summaries,** call `client.beta.organization.analytics.summaries.list(**params)`. It requests /v1/organizations/analytics/summaries and gives back `SyncPageCursor[BetaAnalyticsSingleDayActivitySummary]`.

**If you want user activity,** call `client.beta.organization.analytics.users.list(**params)`. The path is /v1/organizations/analytics/users and the result is `SyncPageCursor[BetaAnalyticsUserActivity]`.

**If you want project activity,** decide which of two separate methods you mean. The one nested under the chat app, `client.beta.organization.analytics.apps.chat.projects.list(**params)`, requests /v1/organizations/analytics/apps/chat/projects and returns `SyncPageCursor[BetaAnalyticsProjectActivity]`. The one directly under `analytics`, `client.beta.organization.analytics.projects.list(**params)`, requests /v1/organizations/analytics/projects and returns `SyncPageCursor[BetaAnalyticsSessionProjectActivity]`.

**If you want activity for connectors, plugins, skills or artifacts,** use the resource of that name. Each returns a `SyncPageCursor` of its own item type:

| Call on `client.beta.organization.analytics` | GET path | Item type |
|---|---|---|
| `connectors.list(**params)` | /v1/organizations/analytics/connectors | `BetaAnalyticsConnectorActivity` |
| `plugins.list(**params)` | /v1/organizations/analytics/plugins | `BetaAnalyticsPluginActivity` |
| `skills.list(**params)` | /v1/organizations/analytics/skills | `BetaAnalyticsSkillActivity` |
| `artifacts.list(**params)` | /v1/organizations/analytics/artifacts | `BetaAnalyticsArtifactActivity` |

**If you want to fetch one record by identifier or change something,** analytics has no method for it, since `list` is all that these resources expose.